When you need to know how a self-hosted Claude Managed Agents environment's work queue looks right now, ask for its statistics, a beta call. On the command line that is `ant beta:environments:work stats`. A Go or C# program calls `client.Beta.Environments.Work.Stats()`, while Python, TypeScript and Ruby code calls `client.beta.environments.work.stats()`. All of these map to one HTTP endpoint, which takes the environment's ID in its path:

```
GET /v1/environments/{environment_id}/work/stats
```